A property-management firm runs separate agents for leasing and maintenance on a self-hosted Claude Managed Agents server. To split usage between them, a developer has been matching timestamps in gateway logs by hand.

The server can label each model call instead. `inference.headers`, a file-only map of headers added to every model call, accepts values written as `{ from: <source> }`. The header names here are his own:

```yaml
inference:
  headers:
    x-agent: { from: agent_id }
    x-session: { from: session_id }
```

`agent_id` gives the ID of the session's agent, even on a subagent's calls, so delegated work counts under that agent. `session_id` gives the session's ID. Other sources include `request_id` for the model call's ID and `environment_id` for the session's environment. For metering by person, `creator_subject` and `creator_issuer` describe the session's creator, and the server omits those two from calls to an inference provider's own hostname.